A graduate student writing about AI and software security needs a figure for how many real flaws organizations have reported finding with Anthropic's cybersecurity models.

Anthropic published one on November 30, 2026, when it announced Claude Mythos 5.2 in AWS GovCloud (US). A subset of the organizations in its earlier limited-access program for Claude Mythos models reported that they uncovered at least 129,000 verified software vulnerabilities between April and July 2026.

Three qualifiers should travel with the number when she cites it. It is a minimum, stated as "at least." It comes from a subset of the program's organizations rather than all of them. And the organizations reported it themselves. The period covered, April to July 2026, also predates the November announcement about AWS GovCloud (US).